`gsc-ctr-opportunities` is one of the 12 read-only skills in the Google Search Console – Automations.app plugin, which is listed in the Claude marketplace. It prioritizes Search Console pages, or query–page pairs, that have high impressions and low CTR (click-through rate). The skill also drafts title or snippet improvements, which the listing describes as testable.